Before a trade show, the maker of a furniture-configurator demo wants its Claude requests sent to a stand-in server, without editing the code that builds each request.

The Anthropic Java SDK calls the destination the base URL, and its default is `"https://api.anthropic.com"`. There are three ways to change it: the `baseUrl()` builder method, the `anthropic.baseUrl` system property, and the `ANTHROPIC_BASE_URL` environment variable. A client created with `fromEnv()` reads the last two, so the demo machine needs only one of them set. In code, the change looks like this:

```java
AnthropicClient client = AnthropicOkHttpClient.builder()
    .fromEnv()
    .baseUrl("https://example.com")
    .build();
```

When `anthropic.baseUrl` and `ANTHROPIC_BASE_URL` are both set, the system property takes precedence. After the show, a property left in the launch script would keep redirecting traffic even if the environment variable were corrected.